**A 400 error from forcing a tool under extended thinking**

An application that still uses extended thinking, the deprecated thinking mode in the Claude API, gets a 400 error if it tries to force a tool call. The two forcing values are `any` and `tool`. A request that doesn't force a call avoids this conflict, because `auto` and `none` are accepted under extended thinking just as they are under adaptive thinking. The parameter that holds these four values, and the one to inspect when this error appears, is `tool_choice`.